How many `ant` CLI profiles you have decides the cleanup after Claude Platform Admin API work. With no profile besides the one used for the admin sign-in, there is nothing to switch back to, so run `ant auth logout --all`; it removes all profiles and credentials and revokes the tokens server-side. With another profile, switch back to the previously active one. The admin credential still sits on disk then, and if the next admin session won't need it, `ant auth logout --profile admin` deletes it and revokes that profile's tokens.